**I assumed RUNBOOK.md in the Zoom plugin's Video SDK Web folder is a required file that the skill needs. Am I wrong?**

That assumption is mistaken. The "Video SDK Web 5-Minute Preflight Runbook" in the Zoom plugin for Claude, part of Anthropic's knowledge-work-plugins repository, states that the skill's entrypoint is `SKILL.md`. It calls itself "an operational convention (recommended), not a required skill file." Following it is advised, but the skill is entered through `SKILL.md`.

The runbook attaches a warning as well: Zoom SDK and API names can drift from one version to another. It therefore says to validate current names against the docs or raw docs before release.